For your team to read Transcripts and Safety Cases from a Claude Platform on AWS workspace on Enterprise Frontier Safeguards (EFS, beta), Anthropic needs a bucket to send them to. Provide one even if the Claude Console presents it as optional; without it, the save could fail or Anthropic Human Review could remain on. Choose with care, as you can't clear the saved bucket while EFS is in use on the workspace, and you have to ask your Anthropic account team ahead of any switch to another bucket. The setting in question is **Safety Case and Transcript storage**.